**Textbook passage: connections and toolsets in a Messages API request**

A remote MCP server is a service that hosts tools. The MCP connector, a beta feature of the Claude API's Messages API, lets Claude call those tools directly, because Anthropic makes the connection to the server from its own side. A request opts in by sending the beta flag `mcp-client-2025-11-20` through `client.beta.messages.create(...)`.

Such a request describes the server in two places, and each place has its own job.

The first is the `mcp_servers` array, which says where each server lives. One element looks like this:

```json
{"type": "url", "url": "<server URL>", "name": "<server-name>", "authorization_token": "<optional>"}
```

The `authorization_token` key is optional and can be omitted.

The second is the `tools` array, which must contain an entry called a toolset. A toolset has the type `mcp_toolset` and points back at a server:

```json
{"type": "mcp_toolset", "mcp_server_name": "<server-name>"}
```

The two parameters are required together. The value of `mcp_server_name` has to match a `name` from `mcp_servers`, and every server listed there needs exactly one toolset. A request that defines a server and omits the toolset is rejected as a validation error.

The toolset is also where per-tool settings go. Its optional `default_config` field holds defaults for all of the server's tools, and its optional `configs` field holds overrides for single tools, keyed by tool name. A `default_config` of `{"enabled": false}` puts the toolset in allowlist mode: the default is off, and the overrides in `configs` name the exceptions.